Real-time debugging of a Vercel deployment calls for logs that stream live, and the `--follow` flag provides that stream in the Vercel plugin for Claude Code. Two other headline capabilities sit beside it: pushing to production takes just one command, and setting up a project is streamlined and comes with environment variable management. Together these make up the key features named on the plugin's claude.com marketplace page.